An infrastructure engineer at a freight booking company automates adding and removing the organization's external keys on Claude Platform on AWS. He granted the automation role `aws-external-anthropic:Create*` and `Delete*`, and both calls are still denied.

The IAM actions for these routes use other verbs, so those wildcards do not match them:

| Route | IAM action |
| --- | --- |
| `POST /v1/organizations/external_keys` | `RegisterKey` |
| `GET /v1/organizations/external_keys` | `ListKeys` |
| `GET /v1/organizations/external_keys/{id}` | `GetKey` |
| `POST /v1/organizations/external_keys/{id}` | `UpdateKey` |
| `DELETE /v1/organizations/external_keys/{id}` | `DisableKey` |

Adding a key needs `aws-external-anthropic:RegisterKey`, and the `DELETE` route needs `aws-external-anthropic:DisableKey`. Naming those two in the policy resolves the denials. CloudTrail classifies all five external key actions as Management events, its class for control-plane operations.